`openssl x509 -in ca.crt` prints the certificate authority (CA) fingerprint for a Claude Enterprise MCP tunnel install that uses your own server certificate, whatever the deployment type. On release 3.0.0 or later, run it from the directory containing `ca.crt`:

```bash
openssl x509 -in ca.crt -noout -fingerprint -sha256 | cut -d= -f2 | tr -d : | tr A-F a-f
```

The result only identifies the install's CA if that `ca.crt` belongs to the CA that signed the `tls.crt` deployed on the install.